An accounting-software developer has a Claude agent that sorts expense reports. Its setup changes perhaps once per release, yet he maintains a home-made admin module inside the app just to create it, look at it and retire old copies.

Those jobs belong to the control plane, the relatively static resources of the Claude API: agents, environments, skills, vaults and files. They get touched once per deploy or ad hoc, and that rhythm fits the Anthropic CLI, `ant`, better than application code.

The typical control-plane calls line up with what his module does:

- `ant apply` syncs definitions kept as files in the repo.
- `list` and `retrieve` let him inspect resources from a terminal.
- `archive` handles the ones he is retiring.
- `--debug` is there for troubleshooting a call.

The SDK stays in his app for sessions and events, which change with every task.